After an architecture firm put its own model gateway in front of a self-hosted Claude Managed Agents server, the agent that reviews floor plans began commenting on link text instead of rooms and doorways. The app had always passed each plan and its specification sheet as a web address in the user message.

The gateway explains the change. A `url` source in a user message loads when the self-hosted server calls the Claude API with no model gateway in between. In any other setup, the model receives just the URL and never sees the picture or the file. The fix is to put the content in the message itself: send floor-plan images with a `base64` source, and send the specification sheet with either a `base64` source or, because it is a document, a `text` source.